During review of a laundromat's machine-status bot, a colleague flags two lines: `return a + b` in the function that totals loads, and a bare dictionary returned by the function that reports a washer's state. Both functions are tools that Claude calls.

With the beta tool runner in Anthropic's SDKs, which executes tools automatically, structured data such as a number or a JSON object must be encoded as a string before it is returned. That string then becomes a single text content block. The Python fixes are:

```python
return str(a + b)
return json.dumps({"washer": 3, "status": "free"})
```

The same corrections in TypeScript, inside a tool's `run` function:

```typescript
return String(input.a + input.b);
return JSON.stringify({ washer: 3, status: "free" });
```

Depending on the SDK's tool signature, a tool may instead return content blocks (text, image, or document).